In a Claude API response, a `stop_reason` of `"model_context_window_exceeded"` reports that output generation hit the edge of the context window and ended there. Claude 4.5 models and newer behave this way. They take a request even when input tokens plus `max_tokens` total more than the window, and this stop reason shows up only if the generated text really reaches the limit. Input that exceeds the window on its own is handled differently: it produces a 400 `invalid_request_error` on every model.